**Finding out who decided, and when**

A team lead at a consulting firm asks Nadia, the organization's administrator, who turned down her request for more spending room and on what day. Nadia has been tracking such decisions by hand in a shared note.

The Claude API records this in the `BetaSpendLimitIncreaseRequest` object, which the beta organization API's Deny Spend Limit Increase Request endpoint returns. Three fields describe the decision. `resolved_by` identifies who approved or denied the request. `resolved_at` is a date-time string such as `"2019-12-27T18:11:19.117Z"`. `resolution` tells how the request was resolved, for example `{"type": "decision"}`.

Each of the three can be null, and `resolution` is `null` for as long as the request is pending. Nadia can store these fields from the response in place of her note, with a null check on each. The requester appears separately, in `actor`.